# Decision guide: is Amplitude sign-in the right way to connect Claude Tag?

Claude Tag, which lets Claude answer in an organization's channels using credentials of its own, can reach Amplitude in more than one way. Three questions settle which one fits.

**1. Where does Amplitude host your data?**
Look at the address where your team signs in. If it is `app.eu.amplitude.com`, your organization's data lives in Amplitude's EU data center, and the right choice is the API key route (**Paste an API key**), which uses a project API key and secret key. The **Sign in to Amplitude as Claude** route connects to the MCP server for the US data center. Its connect form shows that server, `https://mcp.amplitude.com/mcp`, and fills in the connector's allowed host with it automatically.

**2. How do you want to limit what Claude does?**
On the API key route, you restrict the key pair to `GET` requests in Claude Tag so that it authenticates reads only. That restriction has no effect on the sign-in route. There, Amplitude determines what the signed-in user can read and change, and the user's roles and project access apply to all of Claude's requests. Choose sign-in when Claude should also build or change content, such as creating a chart or updating a dashboard, and sign in as a dedicated user instead of yourself.

**3. Does the Amplitude entry cover the API you need?**
Some Amplitude APIs fall outside the **Amplitude** entry in the connector list. The User Profile API is one: it lives on `profile-api.amplitude.com` and authenticates with a different header. Connect an API like that to Claude Tag as a custom service.